Before inviting someone by email to a Claude chat on claude.ai, it helps to know which parts reach them. The messages so far, any artifacts among them and the sharer's name are all visible. Where Claude used a connector or an MCP tool call, the recipient reads Claude's final response and never the raw data behind it. Attached files stay hidden too, with one exception for sharing done within the sharer's own organization. This captured view of the chat at sharing time is called the snapshot.